# Code review: a `managedMcpServers` entry for the remote Microsoft 365 connector

Administrators who manage Claude Desktop on 3P through JSON or a plist add Anthropic's hosted Microsoft 365 connector as an entry in `managedMcpServers`, the setting for managed Model Context Protocol (MCP) servers. This draft came in for review:

```json
{
  "name": "m365",
  "url": "https://microsoft365.mcp.claude.com/mcp",
  "transport": "http",
  "oauth": {
    "clientId": "07c030f6-5743-41b7-ba00-0a6e85f37c17",
    "tenantId": "DIRECTORY_TENANT_ID",
    "scope": "api://07c030f6-5743-41b7-ba00-0a6e85f37c17/access_as_user"
  }
}
```

**`clientId` holds the wrong ID.** The value is Anthropic's connector app ID, which belongs in the scope string. `clientId` takes the Application (client) ID of the desktop client app that the organization registers under **Entra admin center → App registrations → New registration**. That registration uses *Accounts in this organizational directory only* as its supported account types and has a *Mobile and desktop applications* redirect URI of `http://127.0.0.1/callback`.

**`scope` is incomplete.** It should end with `offline_access`, which lets the desktop refresh its token without re-prompting.

**The absence of a secret is correct.** The desktop client app is a public client that signs in with PKCE (Proof Key for Code Exchange).

The corrected entry:

```json
{
  "name": "m365",
  "url": "https://microsoft365.mcp.claude.com/mcp",
  "transport": "http",
  "oauth": {
    "clientId": "DESKTOP_APP_APPLICATION_CLIENT_ID",
    "tenantId": "DIRECTORY_TENANT_ID",
    "scope": "api://07c030f6-5743-41b7-ba00-0a6e85f37c17/access_as_user offline_access"
  }
}
```

Both uppercase placeholders must be replaced with real IDs, and `tenantId` takes the Directory (tenant) ID. The three `oauth` values match the Client ID, Tenant ID, and Scope fields of the **Microsoft 365** remote template. For FedRAMP or GovCloud, the `url` and the app ID inside `scope` both differ, and the Anthropic representative supplies them.